Getting a draft back in the middle of a long deploy takes no second session in Claude Managed Agents. The user tells a release agent to deploy, the client starts its custom `deploy` tool in the background, and a request for the release note goes to the same session while the tool call remains open. The draft doesn't have to wait until the deploy is done. The feature behind this is async tools, part of the Managed Agents beta that uses the header `managed-agents-2026-04-01`.